**Sandboxed command needs to send Apple Events in Claude Code**

*macOS, sandbox on. One of my commands has to send Apple Events. Any setting for that?*

There is one: `sandbox.allowAppleEvents`. Claude Code added it in version 2.1.181 (June 17, 2026), and it lets commands running in the sandbox send Apple Events on macOS. The setting is opt-in, so updating Claude Code doesn't grant the ability by itself; you have to turn it on. It is specific to macOS. Confirm with `claude --version` that you're on 2.1.181 or later before you look for it, because that is the release in which it first appeared.